The initial Primary Owner invitation, sent when Anthropic provides a new Claude Enterprise organization, expires after 21 days. That is the same expiration period that applies to member invitations on Team and Enterprise plans. A Primary Owner whose initial invitation has expired should reach out to their account manager.